The content of a code execution tool result in the Claude Messages API takes one of three forms. It can be an error (`CodeExecutionToolResultErrorObject`), a result (`CodeExecutionResultBlock`) or an encrypted result (`EncryptedCodeExecutionResultBlock`), and the union of these is named `CodeExecutionToolResultBlockContent`. Each form has a param version: `CodeExecutionToolResultErrorParam`, `CodeExecutionResultBlockParam` and `EncryptedCodeExecutionResultBlockParam`. Those three together make up `CodeExecutionToolResultBlockParamContent`.